RLHF, or reinforcement learning from human feedback, was used to train Claude to be a more helpful assistant. The technique trains a pretrained language model to behave consistently with human preferences, which can include following instructions more effectively or acting more like a chatbot. Anthropic's paper on RLHF, which gives more details, is available at https://arxiv.org/abs/2204.05862.